Prefill, in the Claude Messages API and in Message Batch request `params`, means making the last entry of `messages` an `assistant` message. The response then continues immediately from that content, which constrains part of what the model writes. Not every model supports it: on those that don't, creating a message that ends with a partial `assistant` response returns a 400 error. For a model that supports prefill, `messages` can look like this:

```json
[
  {"role": "user", "content": "What's the Greek name for Sun? (A) Sol (B) Helios (C) Sun"},
  {"role": "assistant", "content": "The best answer is ("}
]
```